**Q: Security review wants an inventory. What ends up in our Google Cloud project after applying `customer-bucket-setup-gcs.tf`?**

That single Terraform file, downloaded from the Claude Console, builds the Google Cloud side of customer-owned storage for Enterprise Frontier Safeguards (EFS, in beta), the feature that keeps a workspace's Sealed Safety Data in a bucket in your own cloud account. Your inventory has four items:

- The Cloud Storage bucket.
- A Cloud KMS key with the `HSM` protection level, which encrypts that bucket.
- Custom roles.
- Grants to Anthropic's accounts.

The file also prepares the bucket to hold Transcripts and Safety Cases. Flag that part for your reviewers: those files aren't sealed, so anyone who downloads them can read them.